The first command in the Helm check for switching a Claude Enterprise MCP tunnel to a certificate authority (CA) that setup added decodes the CA certificate from the `mcp-tunnel` Secret and writes it to `ca.crt`. Any file already named `ca.crt` in the current directory is overwritten. For research preview tunnels, this repair is valid only on release 3.0.0 or later.

```bash
kubectl -n mcp-tunnel get secret mcp-tunnel -o jsonpath='{.data.ca\.crt}' | base64 -d > ca.crt
```